Pratham's Anytime Testing Machine (ATM), a practice assessment system that uses Claude, starts from paper. Students write their answers by hand and then photograph them. The system converts those images to text, and Claude evaluates the resulting responses on three things: content, accuracy and expression. The education nonprofit designed this workflow around the conditions in which it operates.